**`unsupported_request_behavior="continue_unthreaded"` (Python)**

`unsupported_request_behavior="continue_unthreaded"` configures the message thread helper in Python `anthropic` 2.2.0 or later. Message threads (beta) keep a conversation on the server. With this value, the helper sends the current turn and all later ones without `thread` in two cases: the API returns `thread_unsupported_request`, or the continue request right after a replay (a full resend of the conversation) returns `thread_not_found` again, which means the API can't store that conversation.

```python
thread = client.beta.messages.thread(
    model="claude-opus-5-6",
    max_tokens=16000,
    unsupported_request_behavior="continue_unthreaded",
)
```